**Porting guide: will a laptop script run in Claude's code execution container?**

A Python script that works on a developer's machine may not work when Claude runs it through the Claude API's code execution tool. Four checks reveal most mismatches.

**1. Interpreter and hardware.** The isolated container runs Python 3.11 on 1 CPU, with 5 GiB of RAM and 5 GiB of disk. Syntax from a newer Python version, or a dataset that needs more memory than that, will not fit.

**2. Network use.** Remove every download and remote call, since the container has no internet access.

**3. Imports.** Compare the script's third-party imports with the pre-installed set:

| Purpose | Libraries |
| --- | --- |
| Data science | pandas, numpy, scipy, scikit-learn, statsmodels |
| Visualization | matplotlib, seaborn |
| Math | sympy, mpmath |
| File processing | openpyxl, xlsxwriter, pillow, pypdf, pdfplumber, python-docx, python-pptx |
| Utilities | tqdm, python-dateutil, pytz, sqlite3 |

A package outside the pre-installed libraries cannot be added at runtime. The missing internet connection is the reason, so a setup step that installs dependencies has to be dropped and the code rewritten around the available libraries.

**4. Shell steps.** A script that is launched from the command line still has a way to start. Once `code_execution` is in the `tools` array, Claude automatically has `bash_code_execution`, which runs shell commands in the container. The output comes back in a `bash_code_execution_tool_result` block, where `return_code` shows success or failure.

As an example, a script that reads a workbook with openpyxl, fits a model with statsmodels and draws a chart with seaborn passes the import check unchanged. The same script fails check 2 if it first fetches the workbook from a URL.